In Claude's mixed-TTL prompt cache billing, `B` (the last 1-hour `cache_control` block after the last hit) and `C` (the last `cache_control` block) are compared with `A` (the last cache hit). Whichever of `B` or `C` is larger than `A` is necessarily a cache miss. At one extreme, every breakpoint misses, `A` is zero, and no cache read is billed. At the other, a 1-hour breakpoint misses while the later, final 5-minute breakpoint hits, so all three positions coincide and the entire cached prefix is charged as a cache read.